**How to check a logo's XML on a PowerPoint slide**

These steps follow the PowerPoint XML Reference in the pitch-deck skill of the Pitch Agent plugin (GitHub repository anthropics/financial-services). That document assigns image insertion to python-pptx and offers its OOXML patterns for reference and for targeted edits to elements that already exist. It also says to work on a backup copy and never on the original file.

1. Find the picture. A slide image is a `<p:pic>` element with three children, as in the document's logo example:

```xml
<p:pic>
  <p:nvPicPr>
    <p:cNvPr id="99" name="Company Logo"/>
    <p:cNvPicPr>
      <a:picLocks noChangeAspect="1"/>
    </p:cNvPicPr>
    <p:nvPr/>
  </p:nvPicPr>
  <p:blipFill>
    <a:blip r:embed="rIdLogo"/>
    <a:stretch>
      <a:fillRect/>
    </a:stretch>
  </p:blipFill>
  <p:spPr>
    <a:xfrm>
      <a:off x="10800000" y="200000"/>
      <a:ext cx="800000" cy="600000"/>
    </a:xfrm>
    <a:prstGeom prst="rect">
      <a:avLst/>
    </a:prstGeom>
  </p:spPr>
</p:pic>
```

2. Read the placement in `<p:spPr>`. The coordinates are in EMUs (914400 per inch), and x=10800000, y=200000 puts the logo at the top right of the slide. The geometry is `prst="rect"`.

3. Note the `r:embed` value on `<a:blip>` inside `<p:blipFill>`. It is a relationship ID, here `rIdLogo`.

4. Open `ppt/slides/_rels/slideN.xml.rels` and confirm that a relationship with the same `Id` exists:

```xml
<Relationship Id="rIdLogo" 
  Type="http://schemas.openxmlformats.org/officeDocument/2006/relationships/image" 
  Target="../media/logo.png"/>
```

The `Target` attribute names the image file, and the `Type` marks the relationship as an image.

5. Confirm that the `id` on `<p:cNvPr>` is not repeated, since shape IDs must be unique on each slide.

The fourth step matters because the PowerPoint XML Reference warns that a missing relationship or invalid XML can corrupt the entire file.